Two products share one Claude integration at a software company on Google Cloud's Agent Platform: a generic office newsletter writer and a clinic note-drafting tool whose prompts contain patient details. The lead engineer wants to turn on encrypted prompt copies in the company's own buckets for both, and points out that the company already signed a Business Associate Agreement (BAA) with its cloud provider.

The feature in question is Enterprise Frontier Safeguards (EFS), in beta, and the note-drafting traffic has to stay out of it. EFS must not be used for traffic that includes protected health information (PHI), and a BAA with the cloud provider does not change that rule. A second check decides whether even the newsletter writer can use it: if the company has a BAA with Anthropic, EFS is not currently available for that organization on Google Cloud's Agent Platform.